Buyers using a specialty coffee importer's research assistant ask about this season's harvest outlook, then reply, "Says who?" Without references to point at, nobody acts on the answers.

The web search tool on Claude Platform handles both needs: it searches the web and cites the results. In the Python SDK:

```python
client = anthropic.Anthropic()

response = client.messages.create(
    model="claude-opus-5-6",
    max_tokens=4096,
    messages=[
        {"role": "user", "content": "What is the coffee harvest outlook this season?"}
    ],
    tools=[{"type": "web_search_20250305", "name": "web_search", "max_uses": 10}],
)
```

The Claude API runs the search itself. The response shows a `server_tool_use` block for the call, followed by a `web_search_tool_result` block. On a long-running turn, the API might stop with `pause_turn`; to continue, send the paused content back as an assistant message in a new request.